Someone building a Zoom Video SDK app for macOS can follow a nine-step reading order that begins with `macos.md` and ends with troubleshooting of common issues. Between those, it moves through two concept files (lifecycle workflow, then architecture), a session-join-pattern example, high-level scenarios, and three references covering the macOS reference map, environment variables, and versioning and compatibility. This sequence is the "Start Here" list of `zoom-video-sdk-macos`, a skill in the partner-built Zoom plugin in Anthropic's knowledge-work-plugins repository.